**Renewing the MCP Tunnels gateway certificate on a schedule**

A scheduled job for MCP Tunnels, the private beta link between Claude and private MCP servers, can skip reissuing the gateway's server certificate until it nears expiry. With `--renew-before=720h`, nothing happens while more than 30 days remain, whereas the default `0` renews on every run.

```shell
docker compose run --rm setup renew-cert --output=dir:/data --renew-before=720h
```

The stored CA signs the replacement, so no API call is needed. Validity is `2160h` unless `--cert-duration` changes it, and omitting `--output` writes to `k8s-secret:mcp-gateway`. The subcommand is `setup renew-cert`.